Engineers who want to explore a warehouse, write data pipelines and manage Apache Airflow from within their coding workflow can find a plugin built for that in the Claude plugin marketplace. It is called Data Engineering, its page is claude.com/marketplace/plugins/data-engineering, and its short summary reads "warehouse exploration, pipeline authoring, Airflow integration."